**Q: Fastest way to turn on prompt caching in the Claude API's Python SDK?**

Use top-level auto caching: pass `cache_control={"type": "ephemeral"}` on the request itself.

```python
import anthropic

client = anthropic.Anthropic()
r = client.messages.create(
    model=MODEL,
    max_tokens=512,
    system=SYSTEM_PROMPT,
    tools=TOOLS,
    messages=messages,
    cache_control={"type": "ephemeral"},
)
```

Here `MODEL`, `SYSTEM_PROMPT`, `TOOLS` and `messages` are your own values. The Claude API places a single breakpoint, the marker that ends the cached prefix, after the last cacheable block and slides it forward as the conversation grows. Auto caching only pays off if the prefix is actually stable. A timestamp or request ID in the system prompt or a tool description changes the cache key on each call, and cache reads then stay at zero.